Marcus leads a small game studio and keeps several Claude Code background sessions running, which he manages from agent view. He types every new task and every reply there, although he speaks his prompts in ordinary sessions.

Voice dictation reaches agent view too when it is in hold mode, the push-to-talk mode that records while a key is held. If he has been using tap mode, he switches first:

```
/voice hold
```

He then focuses either the dispatch input or a reply in the peek panel and holds his push-to-talk key, which is `Space` unless he has rebound it. His speech is dictated to the background session. The usual requirements still apply: authentication with a Claude.ai account and a local microphone, which rules out cloud sessions and SSH sessions.